Structured outputs on Claude Mythos Preview and models numbered 5.5 or lower has three pitfalls that raise no error. A string `enum` or `const` value can come back with capitalization that differs from the schema. An optional property listed before a required one can be skipped even when the input has a value for it. A `"$ref": "#"` (a reference to the root schema) placed outside `$defs` and `definitions` produces an empty or invalid value. The stop reason `schema_enforcement_failed` won't signal any of them, since these models don't return it.